# Worked example: how much of a connector's traffic is read-only?

An administrator at a Claude Enterprise organization calls Get Connector Usage (`GET /v1/organizations/analytics/connectors`, a beta Claude API analytics endpoint that requires the `read:analytics` scope) for one September 2026 day. Suppose a row contains these illustrative values:

```json
{
  "connector_name": "atlassian",
  "read_call_count": 300,
  "write_call_count": 100,
  "unclassified_call_count": 600
}
```

**Total.** Every tool call on a classified surface lands in one bucket only, so the day's classified calls number 300 + 100 + 600 = 1,000. These figures count calls and say nothing about how many people made them.

**Coverage.** A trusted read-only annotation marked 300 calls as read-only and 100 as not read-only. The other 600 had no trusted annotation, so the read/write split describes 400 of 1,000 calls, or 40%.

**Interpretation.** "75% of calls were reads" holds only for the 400 annotated calls. A large unclassified share is common, because the annotation is optional in the MCP spec and is discarded whenever connector access controls are active.

**Looking back to late May.** The administrator next wants a trend line. Classification is forward-only, and each surface has its own first day:

| Surface | Classified from |
|---|---|
| Claude in Office | 2026-05-29 |
| Claude Code | 2026-05-30 |
| claude.ai | 2026-06-01 |
| Cowork | 2026-06-02 |

On 2026-05-31, then, only Claude in Office and Claude Code calls were classified, so a rise over the next two days may reflect surfaces joining and not heavier use. Cowork adds one more effect: calls from clients that predate annotation forwarding go into `unclassified_call_count`.